A solar installer's crew leads set up several recurring Claude jobs inside one regional claude.ai project. When the region merged with another, a developer removed the project and assumed the schedule went with it. Some jobs stopped, but a Monday parts reminder did not.

The developer had called the Compliance API's Delete project endpoint with a Claude Enterprise Compliance Access Key scoped `delete:compliance_user_data`. For a project in the new projects experience, that call ends some of the project's scheduled tasks, while others can keep running. A successful delete does not guarantee that every recurring job has stopped.

A task that is still running can be deleted in claude.ai by the user who owns it. The practical step is to tell each crew lead that the project is gone and ask them to delete any of their scheduled tasks that remain.